A model can recall information very well across 200,000 tokens of context and still hesitate to answer when the answer rests on one sentence. Anthropic reported this pattern in Claude 2.1, noting that the reluctance arose especially with sentences that had been injected into a document or did not fit their surroundings, and that a small prompt change made it go away. These findings appeared on December 6, 2023, in the Anthropic article titled "Long context prompting for Claude 2.1".